**Matching email addresses when a Sign in with Claude user is new**

Sign in with Claude, a Beta Service whose behavior can change, identifies a person by the `sub` claim in the ID token, the signed JWT that describes the user. When `sub` is new to your app, Step 5 of the flow (creating or linking the account) checks whether an existing account already has the same email address.

That check has two stages. The first is a database lookup on the token's `email` claim that ignores case. The second happens in your own code, where every returned address is compared with the claim again. A database can treat different addresses as matches, and trusting such a match could give the user someone else's account.

The comparison itself is narrow. Lowercase the letters A to Z in both strings and nothing else, avoiding built-in case functions because they might alter other letters too. Then require the two complete addresses to be identical. Dots stay, and so does any text after a `+`.

```python
def ascii_lower(address: str) -> str:
    return "".join(
        chr(ord(c) + 32) if "A" <= c <= "Z" else c for c in address
    )


def same_address(stored: str, claim: str) -> bool:
    return ascii_lower(stored) == ascii_lower(claim)
```

With this Python helper, `Ana.Lee@example.com` equals `ana.lee@example.com`, while `analee@example.com` and `ana.lee+work@example.com` are different addresses. An account whose address fails the comparison doesn't belong to this email and must be left unchanged.

Two shortcuts are ruled out. Don't upsert on the address, and don't let an authentication library link accounts by email unless it obeys every linking rule of Step 5. If no account has the address, show your privacy policy and your own terms before you create one.